Upgrading to Claude Opus 5.6 does not bring a faster variant by default. Assume it has none on any platform unless the Fast Mode docs page lists the model. For a deployment on Google Cloud Vertex AI, the confirmed choices are Claude Mythos 5.2 and Claude Fable 5.2, which are the only models with fast mode there, apart from Opus 5.6 if that page names it for Vertex AI.